**The `/mcp` command in Claude Code**

`/mcp` is a slash command, typed inside a Claude Code session, that checks MCP server status. MCP is an open standard, and MCP servers are among the things that can be loaded into Claude Code. During troubleshooting, `/mcp` gives a focused look at those servers, while `/doctor` runs a wider check of installation, settings, extensions, and context usage.

```
/mcp
```